**Q: The Kubernetes Secret with my self-hosted Agent Proxy token already exists. How do I overwrite it with a rotated token?**

Reuse the command that created the Secret, with two additions. Add `--dry-run=client -o yaml` to `kubectl create secret generic`, and pipe its output to `kubectl replace -f -` with the same context and namespace. The flags and the pipe go before `; unset TOKEN`. For a bearer token in a Secret named `example-api-token`:

```bash
read -rs TOKEN && [ -n "$TOKEN" ] && printf 'Bearer %s' "$TOKEN" | kubectl --context '<context>' -n '<namespace>' create secret generic example-api-token --from-file=example-api-token=/dev/stdin --dry-run=client -o yaml | kubectl --context '<context>' -n '<namespace>' replace -f -; unset TOKEN
```

Replace `<context>` and `<namespace>` with the proxy's cluster context and namespace. Run it in your own Bash terminal, and paste the token only when the command waits for it.